A connector developer can ask Claude users for an **OAuth client ID**, an **OAuth client secret**, or both when they add the connector, and can make each one mandatory or optional. Listings whose customers have their own server addresses under a URL pattern get a further field, **Server URL**, and Claude rejects an entry that doesn't match the pattern. All of these fields belong to the form that Claude shows for the `custom_connection` authentication type, in which customers supply the OAuth client themselves.